A finance analyst builds revenue projections from the sales team's customer database, and she has learned to distrust it. Busy sellers skip entries, so a deal can look healthy on screen when the conversations behind it say otherwise. She wants answers that reflect what took place with the customer.

The Backstory plugin for Claude addresses this gap, by its own account. Its listing in the Claude marketplace says: "Get answers based on what actually happened, not just what got logged in your CRM." A CRM, or customer relationship management system, is the database she relies on. The claim is the listing's own.

The listing describes a wider base of material than the CRM alone. Backstory connects Claude to a team's deal and account history, meaning every email, meeting, and call as well as every CRM record. The analyst could ask Claude about pipeline risk against that history.